**My Ruby code keeps Slack scopes as an array, `["channels:read", "chat:write"]`. Pass that straight into the Claude Managed Agents vault credential? And Slack's client ID looks like a decimal number.**

Follow the string forms used for an `mcp_oauth` credential in the beta vault API. Inside the `refresh` hash, `scope` is written as one string with a space between scopes, and `client_id` is quoted as a string despite looking numeric.

```ruby
refresh = {
  token_endpoint: "https://slack.com/api/oauth.v2.access",
  client_id: "1234567890.0987654321",
  scope: "channels:read chat:write",
  refresh_token: "xoxe-1-...",
  token_endpoint_auth: {
    type: "client_secret_post",
    client_secret: "abc123..."
  }
}
```

Calling `join(" ")` on your array yields `"channels:read chat:write"`. The key is the singular `scope`. This hash goes under `refresh:` in the `auth` argument of `client.beta.vaults.credentials.create`.